Devon tests a storefront with a Python agent that drives a browser through one MCP server and reads issues through another. Tired of approvals, he put `"mcp__*"` in his allow list, yet the calls keep asking for permission.

The Claude Agent SDK ignores an allow glob that doesn't name a server. Both `allowed_tools=["*"]` and `allowed_tools=["mcp__*"]` auto-approve nothing. A wildcard in an allow rule is accepted only after a literal `mcp__<server>__` prefix naming one server that he configured:

```python
allowed_tools=["mcp__puppeteer__*", "mcp__github__get_*"]
```

The first entry matches every tool from the `puppeteer` server. The second matches only the `get_` tools from the `github` server. Each additional server needs its own prefixed entry. Deny rules are looser: there, `"*"` and `"mcp__*"` do match.